**`anthropic-version`, `anthropic-beta` and the API key on raw Managed Agents calls**

`anthropic-version`, `anthropic-beta` and an API key make up the required header set for a raw HTTP call to a Claude Managed Agents endpoint (beta). The version header holds a date such as `2026-10-21`. The key can travel in `x-api-key` or as `Authorization: Bearer <key>`. The beta header is the extra requirement that Managed Agents endpoints add; its value is `managed-agents-2026-04-01`, except on memory store endpoints, which use `agent-memory-2026-07-22`.

```
x-api-key: <key>
anthropic-version: 2026-10-21
anthropic-beta: managed-agents-2026-04-01
```